"Set up single sign-on (SSO)" is the Claude Help Center article that describes how to configure single sign-on for a team. It belongs to the collection "Identity management (SSO, JIT, SCIM)", which also covers provisioning and directory sync. A companion article in that collection, "Important considerations before enabling single sign-on (SSO) and JIT/SCIM provisioning", covers what to review before SSO is enabled.